Five dollars per trivia pack is the spending limit a pub-quiz app's developer has in mind, so he types `Amount = "5"` into his C# session code. He has asked for five cents.

A Managed Agents budget (beta) is expressed through `MaxListCost`, which has two fields, `Amount` and `Currency`. `Amount` is a quoted string that counts cents, so `"500"` is $5 and `"2500"` in `"USD"` is $25.00. The corrected call:

```csharp
var session = await client.Beta.Sessions.Create(new()
{
    Agent = agent.ID,
    EnvironmentID = environment.ID,
    Budget = new() { MaxListCost = new() { Amount = "500", Currency = "USD" } },
});
```

`agent.ID` and `environment.ID` identify an agent and an environment made during setup. The budget has to be part of this create call, as it can't be added to a session afterwards.